Suppose only a sales team's channels should be able to ask Claude about Salesforce records. In Claude Tag, the time to handle that is before the connector is saved, because saving can switch it on across all workspaces and channels at once. That wide default applies to the first credential for a service added through **Organization settings > Claude Tag > Claude's connectors**.